**Which companies are driving our fund's TVPI? Anything in Chronograph GP for Claude for that?**

Use `chronograph-tvpi-attribution-by-company`. TVPI is total value to paid-in capital, a fund-level multiple, and this component of the Chronograph GP plugin decomposes a fund's total value or TVPI into the contribution of each portfolio company. It splits those contributions into realized and unrealized value. It also ranks the top contributors and the top detractors, which shows the companies adding the most and those weighing most on the result. The figures come from Chronograph investment metrics.